Permanently removing a chat through Anthropic's Compliance API also removes every message and file associated with it, and nothing can reverse the operation, which Anthropic describes as destructive. It is performed with a DELETE request on the chat's path. Reading the same chat's message history and file metadata uses a GET request on the `messages` sub-path instead:

```http
# irreversible: Delete chat
DELETE /v1/compliance/apps/chats/{claude_chat_id}

# Get chat messages
GET /v1/compliance/apps/chats/{claude_chat_id}/messages
```